An IT support technician took a ticket from a writer whose Mac refused to run Claude Code inside `~/Documents`. The error named `EPERM`, which on macOS usually means the system is blocking the terminal app from that folder.

The technician walked the writer through Claude Code's fix in order. First, quit the terminal app with Cmd+Q, open it again, return to the folder and run `claude`.

The error persisted, so they ran `ls` in the folder as a check. It still failed, which called for the second step: open **System Settings > Privacy & Security > Files and Folders**, turn on the folder for the terminal app, and then reopen the terminal. After that, the writer could go back to the folder and run `claude` again.